**`max_tokens` as the backstop for an advisory budget (Python)**

`max_tokens` is the absolute ceiling on the tokens Claude generates in a single Messages API request, and a response that reaches it is truncated with `stop_reason: "max_tokens"`. In an agentic loop that uses the beta `task_budget` setting, it supplies the enforcement that the budget lacks: the budget is the pacing target, and a reasonable `max_tokens` stops runaway generation.

```python
with client.beta.messages.stream(
    model="claude-opus-5-6",
    max_tokens=64000,
    output_config={"task_budget": {"type": "tokens", "total": 128000}},
    messages=[{"role": "user", "content": "Audit this repo for security issues."}],
    betas=["task-budgets-2026-03-13"],
) as stream:
    response = stream.get_final_message()
```